A nonprofit running a volunteer-scheduling agent told its contractor to keep spending low. The contractor turned dynamic workflows off, and a month later found them active again. The deploy script fills every unused setting with `null` before sending an update.

This agent uses the `multiagent_20261001` type in Claude Managed Agents (beta), where dynamic workflows (the ability to start workflow runs, in which every agent uses tokens) are enabled by default. When workflows are unwanted or cost should stay low, the setting to send is:

```
workflows: {"type": "disabled"}
```

Later updates that leave `workflows` out keep it off. An update that sends `workflows: null`, however, enables workflows again, which is what the script did. The contractor should send the disabled value once more, then change the script so that future updates either omit `workflows` entirely or repeat `{"type": "disabled"}`.